**Specification: A Transcript Recorder for Claude Managed Agents Sessions**

*Purpose.* A TypeScript service shows replies from a Claude Managed Agents (beta) session as they are written and saves a transcript. It uses live previews, in which `event_start` announces an upcoming `agent.message` and `event_delta` events carry its text ahead of the buffered (finished) event.

**R1. Connect before sending.** The SSE connection must be open before any event is sent. With the service's helpers `openStream` and `sendMessage`:

```ts
const stream = await openStream(sessionId);
await sendMessage(sessionId, text);
```

Code that awaits `sendMessage` ahead of `openStream` is rejected in review.

**R2. Backfill from the list.** A stream covers only the period since it connected. To record a session that already has turns, page through `GET /v1/sessions/{id}/events`, which provides the full history.

**R3. Display previews, store buffered events.** Joined in arrival order under the key `(event_id, index)`, deltas equal a prefix of the buffered event's `content[index].text`, possibly not all of it. That is good enough for the screen and not for the transcript.

**R4. Finalize on the buffered event.** One connection emits at most one `event_start` for an `event_id`, and the buffered event is the last thing it delivers under that `id`. The recorder may therefore write the entry and free the scratch buffer at that point. If the turn errors or is interrupted, the buffered event may never come; close the preview on `span.model_request_end`.

**R5. Consolidate after a drop.** Reopen the stream, fetch history and deduplicate by event ID. The fetch returns buffered events emitted during the gap.

**Out of scope.** Rebuilding the delta sequence later is impossible through the API. `event_start` and `event_delta` exist on the live stream only, never in the session's event list or any thread's history.